**Launching the workshop's on-call assistant**

A participant in Anthropic's `agent-sdk-workshop` who wants to try the incident response exercise begins at the top level of the repository, even though the exercise itself lives in `02-breakouts/sre-agent`. From the repository root, the `workshop` command takes the word `breakout` followed by the exercise name, which for the SRE agent is `sre-agent`:

```bash
./workshop breakout sre-agent
```